The Salesforce MCP Server has a use for builders as well as for knowledge workers. Its listing in the Claude marketplace on claude.com says builders can use the server to configure and customize Salesforce. The stated aim, in the listing's words, is "to move their teams faster than ever."